**A support bot that answers before it checks**

Your Claude API support bot on Claude Opus 5.6 replies directly in cases where you expected a lookup tool to fire. A light nudge raises tool use: "Use the tools to investigate before responding." When that isn't enough, "Always call a tool first before responding." is the stronger form. For the opposite goal of conservative triggering, write "Use your judgment about whether to call a tool or respond directly." All three belong in the system prompt, which steers the boundary that the default `auto` tool choice applies.